**A page that opens from disk and fetches nothing**

Hand-built eval and hillclimb pages in the `claude-api` skill's workflow open straight from `file://` and keep eval data on the machine. Getting there takes three steps: reference no script, font or image on a CDN or elsewhere on the network; inline pictures as `data:` URIs; and extend the restriction to anything embedded in the page with this policy:

```
default-src 'none'; script-src 'unsafe-inline'; style-src 'unsafe-inline'; img-src data:
```

The string goes in a `Content-Security-Policy` meta tag.